While scoring a Claude-powered commit-message generator, an engineer finds the same diff listed three times in the error file and once, with a grade, in the results. He considers deduplicating the error file, or wiping it on each restart.

Neither step is needed. In an eval runner for a Claude app, `errors.jsonl` is a sidecar for attempts that failed before producing a scorable output, and it is append-only across resumes. A `(case, rep)` key, one case at one repetition, appears there once per failed attempt. Three lines for that diff mean three failed attempts.

The graded row settles the outcome: a later success in `results.jsonl` supersedes the earlier error rows for the same `(case, rep)`. The error lines stay in the file, and any `usage` recorded on them still counts toward the run's spend.